**`tenantId`, `clientId`, `scope`, and `toolPolicy` in the local Microsoft 365 connector**

`tenantId` and `clientId` are the organization's values used to set up the local Microsoft 365 connector, which is built into Claude Desktop on third-party inference and runs on each user's device. Two more settings, `scope` and `toolPolicy`, let administrators choose what Claude can read and what it can write through that connector.